Suppose the prompt "Suggest a name for a bakery" has to be sent to Claude from several languages. With the Anthropic Python and TypeScript SDKs, a plain object is enough: `{"role": "user", "content": "Suggest a name for a bakery"}`. The Go SDK nests two helpers, `anthropic.NewUserMessage(anthropic.NewTextBlock("Suggest a name for a bakery"))`, and the message goes inside a `[]anthropic.MessageParam` slice. For C#, the Claude API quickstart uses a dedicated type that takes the text as a property: `new UserMessageParam { Content = "Suggest a name for a bakery" }`.